Hana owns a boutique with her accounting, payments, calendar and email tools all linked up. She asks whether one of them being down will sink her whole business report.

It will not. The business-pulse skill in Anthropic's Small Business plugin tells Claude to fire all its data calls in a single tool-call batch, in parallel, instead of pulling them one after another. A complete pulse, the skill's name for the report, typically takes 8–15 parallel calls. If one call errors, the rest proceed normally, and the failed source appears under "Sources unavailable" at the bottom of the pulse. Should one of Hana's payment connectors fail on a given run, she would still get her other sections and would find that source named at the bottom.